While reviewing budget requests, a finance chief at a pharmacy chain hears the same argument twice: everyone else is spending more on AI, so a larger budget will fix the company's slow progress. She wants to know whether either half of that is true.

Anthropic's article on its Enterprise AI Transformation Guide for Retail speaks to both halves. On spending, it cited a PwC report that 88% of executives planned to increase AI investment in the year the article was written. The figure is PwC's, and it describes plans.

On the second half, Anthropic disagreed with her colleagues, writing that "investment alone isn't the bottleneck." It pointed to other obstacles for retailers: fragmented technology stacks, seasonal demand cycles that make return on investment hard to model, and scarce teams that understand both retail operations and AI.